**Sibling pull requests for the Anthropic SDK for Python**

Sibling PRs are the pull requests that carry the same behaviour change into the other SDKs. The CLAUDE.md contributor guide of anthropic-sdk-python asks for two things when a pull request changes behaviour in the Anthropic SDK for Python. The contributor ports the change to the other SDKs, and the contributor links the sibling PRs.